`subagents.inline_agents`, `workflows.inline_agents` and `workflows.predefined_agents` work together to hold a `multiagent_20261001` coordinator in Claude Managed Agents (beta) to predefined workers while dynamic workflows are on. Inline agents are those that the agent defines itself. The first two settings are each disabled, and the third lists the workers. Written as dotted paths, the two disabled settings are:

```
subagents.inline_agents: {"type": "disabled"}
workflows.inline_agents: {"type": "disabled"}
```

Disabling `subagents` entirely is not a substitute, as that turns the roster off too.